**Encrypting Workspace data with a customer-managed key**

For an Anthropic Workspace's stored data to be encrypted with a customer-managed encryption key (CMEK), the organization must have CMEK enabled, and the Workspace must reference a key configuration. The External Keys API is what creates such configurations. Once the reference is set, the key that it points to encrypts the data stored for the Workspace. The configuration's ID appears in Terraform as `external_key_id`, on the Anthropic Terraform provider's `anthropic_workspace` data source.